**Same request, different model, and the thinking block is gone**

A developer points an unchanged Claude API request at another Claude model and finds that the responses no longer contain a thinking block. One possible cause is the model's default. Not every Claude model thinks unprompted, and on some of them thinking stays off unless the request turns it on. If the new model is one of those, the request has to set the `thinking` parameter.